For complex tasks where intelligence matters most, efficiency can wait until the task works well. That ordering is what Claude Platform calls starting capability-first. Claude Opus 5.6 is the initial model, prompts are tuned for it, and its results are checked against the application's requirements. Savings come later, during refinement, by lowering the effort parameter (which exchanges intelligence for speed and cost) or by testing a more efficient Claude model.